**Q: Once I configure our OAuth app for Claude sign-in, any Claude user can start using it immediately, yes?**

Not yet. To open the app to any Claude user, you have to publish it for review.

Signing in with Claude, powered by Claude Platform OAuth (beta), lets people sign up for and log in to your product with their Claude account. First you set up your OAuth app, your product's registration with Anthropic, for sign-in. Then you let people sign up from your connector or sign in from your product. Publishing for review is the step that extends access to any Claude user. The beta might not be suitable for production use.